**Q: A teammate mentioned something called Seametric that works with Claude for our mobile game. I'm a bit nervous about connecting it. Could it end up editing our store page or touching our campaigns?**

According to its listing in the Claude marketplace, it will not. The plugin's full name is Seametric Mobile Analytics, and its purpose is to let you ask Claude questions about your mobile apps and games. The listing describes it as read-only, meaning that it looks at data without modifying anything, and puts the limit this way: "Seametric never changes campaigns, budgets, apps or store listings." Your game's store page falls under store listings, and campaigns are named directly, so both of the things that worry you are on the list of what Seametric leaves unchanged.